Compare "List the open bugs" with "I'm working on the release plan for the mobile team. They need to decide what ships first. With that in mind: list the open bugs." The second version tends to get better results from Claude Fable 5, because the model can connect the task to relevant information instead of guessing at intent. The gain is especially relevant to long-running agents spanning multiple workstreams. This pattern is known as giving the reason along with the request.